When a request to register an MCP tunnel's CA certificate through the Claude Admin API fails with HTTP status 403, the response body is worth checking at `error.details.error_code`. Besides the general HTTP errors that any method may produce, the deprecated beta endpoint Create Tunnel Certificate lists one specific code of its own for that field, paired with status 403: `sandbox_egress_restricted`.